Anyone studying Claude on Vertex AI who wants to learn prompt caching, including its rules and a lesson showing it in action, finds it alongside lessons on extended thinking, image support and citations. All four subjects sit between the Retrieval Augmented Generation and Model Context Protocol modules of Claude Academy's course "Claude with Google Cloud's Vertex AI", in the module named "Features of Claude".